"No changes recommended" is a successful result of a Claude API preserved-thinking audit. The audit tests whether a harness keeps thinking blocks valid on models such as Claude Haiku 5.5, which check each block against the conversation that produced it. The verdict has two conditions: the tested slice of conversations replayed thinking on most turns, and nothing was dropped. For that reason the baseline tracks replayed-thinking coverage along with break share (conversations with a break) and the first-break turn distribution.